A solo developer named Lena is adding video calls to a yoga studio's booking site. She picked Zoom's prebuilt interface partly hoping to skip authentication work, and she is considering signing the login token right in the browser to avoid writing a backend route.

The UI Toolkit runbook in the partner-built Zoom plugin (anthropics/knowledge-work-plugins) rules out both shortcuts. According to the runbook, the Zoom UI Toolkit still needs a Video SDK JWT, the signed token used to join a session. That JWT should be generated server-side only, so that the SDK secret is never exposed client-side. Lena therefore needs a server endpoint that signs the token and returns it to the page. The browser receives the finished JWT and passes it to the toolkit as `videoSDKJWT`, while the secret stays on her server.